Aisha, an engineering lead, writes an overnight task for a remote server. It analyzes a repository, starts a workflow, and then calls a connector from her Claude account. She intends to shut her laptop as soon as it begins.

Two parts of that plan depend on her laptop. The task runs in a Claude Desktop SSH session, with Claude Code on the remote server and Desktop on her computer. A new workflow can fail while Desktop is disconnected. Connector calls usually go through Desktop, so they can fail during a disconnect as well.

If a task starts a workflow or calls a connector, Claude Desktop should stay connected to the remote machine while it runs. Either step alone is reason enough. Aisha should leave Desktop running and connected tonight instead of closing the lid.